**Q: We turned on HIPAA readiness in one Claude organization, and a second one processes patient records without it. Can either get Enterprise Frontier Safeguards?**

Neither can. An organization with HIPAA readiness turned on can't get Enterprise Frontier Safeguards (EFS, in beta), which rules out the first.

The second is excluded by what it processes. On Claude Platform, accepting the terms gives EFS access only to organizations that don't process protected health information (PHI). The same PHI limit holds on Claude Platform on AWS and on Claude Models on Google Cloud (Anthropic managed). A Business Associate Agreement (BAA) with Anthropic makes no difference to this rule, so an organization that processes PHI stays ineligible whether or not a BAA is signed.